`skill_id` identifies each entry of the top-level `skills` array on an agent in Claude Managed Agents (beta), while `type` tells Anthropic skills from custom ones. The array has room for up to 500 entries, and the two kinds can appear together in one CreateAgent request:

```json
"skills": [
  { "type": "anthropic", "skill_id": "xlsx" },
  { "type": "custom", "skill_id": "skill_abc123", "version": "1" }
]
```

In this example the custom skill also states a `version`, written as the string `"1"`.